"Upload once, reference many times" is a pattern that some platforms rule out for Claude image input, and linking to a hosted picture is ruled out in the same places. An app that reuses one diagram across many requests must embed it as base64 data when it runs on Claude Models on Google Cloud (Google managed), Amazon Bedrock, or Amazon Bedrock (bedrock-runtime). The reason is that those platforms are base64-only, which excludes both URL references and the `file_id` returned by the Files API.